Vercel's internal agent skills capture the company's own know-how for its agents. They answer working questions such as how to do a migration, how to debug an on-call issue and how to match the design system. Vercel checks these skills into mini repos dedicated to internal agent skills. Andrew Qu, Vercel's Chief of Software, described the effect this way: "Anecdotally, it makes us move a lot faster."